**I found a Claude gift subscription email from a friend that I forgot about for months. I assumed these things last forever, like cash. Can I leave it until I really need it?**

Not indefinitely. A Claude gift subscription expires 365 days after the purchase date. The count starts on the day your friend bought the gift, not on the day you opened the email or noticed it. If the purchase was eight months ago, for example, you have roughly four months left to redeem it. To use it, open the gift email or link and click "Redeem your gift," or enter the gift code at claude.ai/gift/redeem. Either way, redemption happens on the web, not in the Claude mobile app.